Ravi, a platform engineer, has a Claude Code setup in which delegated helpers were given their own permission level at launch. After an update, the value seems to make no difference, and the helpers follow the main session instead.

The cause is a deprecation in Claude Code 2.1.212. That release deprecated the Task tool's `mode` parameter, which became ignored. Subagents, the agents to which a session delegates work, inherit the parent session's permission mode by default.

From 2.1.212, passing `mode` to the Task tool has no effect, so Ravi can remove it from his setup. To understand which permission mode a subagent has by default, he looks at the session that spawned it, because the parent's permission mode is the one that the subagent inherits.